A university's procurement officer is comparing AI learning vendors and has two blank cells in his spreadsheet for one of them: how it hosts institutional customers, and whether a product for faculty exists yet.

For StudyFetch, the Claude-powered learning platform, Anthropic's case study fills both. StudyFetch offers academic institutions enterprise-grade security and compliance, with private cloud servers for each institution. The case study names no particular certifications or standards. On the faculty side, it describes an educator platform as upcoming, with tens of thousands of teachers waitlisted for it. That status and that count reflect the time of the case study, which links the interest to StudyFetch's enterprise focus. His entry should record the educator platform as not yet launched at that time.